"Repurpose content across channels" is a Claude Academy use case for Claude Cowork. It walks through taking a single webinar and producing a blog post, a LinkedIn thread, and short social posts from it, with every piece written in the brand's own voice. Claude Academy files it under Marketing and lists it as a 10-minute task.